The help desk at a publishing house is flooded with screenshots: Claude Desktop is warning staff about older servers and SSH methods. The administrator already plans the upgrade and wants the notices out of people's way.

The managed setting `disableConfigDeprecationWarnings` does this. Claude Desktop v19.39161.1 (2026-12-17, also covering 19.39161.0) extended it so that it also hides the new warnings about older servers and SSH methods. She applies it through the organization's managed configuration on devices with that release or later.

One notice can't be hidden this way. A final reminder still shows in the 24 hours before Claude may stop supporting those servers and methods. She tells the help desk to expect that reminder if the upgrade isn't finished by then.